**Q: Writing a runbook: the host running our MCP tunnel proxy may get compromised someday. What's the sequence?**

The same sequence applies whether you suspect the proxy host, the TLS keys or the tunnel token. For MCP tunnels on Claude Platform (research preview), work in this order:

1. Stop the tunnel stack.
2. Detach the upstream MCP servers from Managed Agent sessions and Messages API requests.
3. Archive the tunnel, which invalidates its token and detaches its domain.
4. Report the suspected compromise to Anthropic support.
5. Re-provision a fresh tunnel, and rotate any OAuth tokens the affected MCP servers issued.
6. Review the proxy, cloudflared and MCP server logs before you restore service.

Claude Enterprise has its own steps for a compromised tunnel, so this list is for Claude Platform only.